**`costAnalytics.list`**

`costAnalytics.list` is the IAM permission that authorizes a single route, `GET /v1/organizations/analytics/cost`, on Claude Models on Google Cloud (Anthropic managed). It is a different permission from `usageAnalytics.list`, which authorizes the usage routes and does not cover cost data. Among the three predefined roles, `roles/claude.admin` includes `costAnalytics.list`, while `roles/claude.user` and `roles/claude.viewer` do not. Google Cloud answers a caller without the permission with an HTTP 403 error.